A school cafeteria's menu bot, written in TypeScript, is about to drop its home-made plumbing, and the developer wants to know which pieces can be deleted safely.

The SDK tool runner (beta) from Anthropic covers four jobs automatically:

1. Executing a tool when Claude calls it.
2. Driving the request/response cycle.
3. Managing conversation state.
4. Providing type safety and validation.

The dispatcher, the resend logic, and the history bookkeeping can therefore go. The input checks need a closer look. If the menu lookup is defined with `betaTool()`, the TypeScript helper based on JSON Schema, the input Claude generates is not validated at runtime, so any needed checks stay inside the tool's `run` function. Defining it with `betaZodTool()` brings Zod validation and requires Zod 3.25.0 or higher.